**Q: Last time our federated MCP tunnel lived in the org's default workspace. The new one goes in a separate analytics workspace. What changes?**

Two extra steps apply when an MCP tunnel with programmatic access is created outside the organization's default workspace. First, add the federation rule's service account to the analytics workspace, because the Tunnels API authorizes against the service account's workspace memberships. Second, pass that workspace's ID to the tunnel stack at deploy time. The setting depends on the deploy method: `api.wif.workspaceId` for Helm, `ANTHROPIC_WORKSPACE_ID` for Docker Compose. You need both steps, as passing the ID does not replace the membership. MCP tunnels on Claude Platform are in research preview.